**My TypeScript MCP server broke after I added debug prints**

*Q: I put a few `console.log()` lines into my TypeScript MCP server, which runs over STDIO, just to see what's happening. Now it doesn't work at all. Surely a print statement is harmless?*

In a STDIO-based Model Context Protocol (MCP) server it isn't harmless. `console.log()` writes to standard output (stdout) by default, and writing to stdout corrupts the server's JSON-RPC messages and breaks the server. The rule for STDIO servers in TypeScript is never to use `console.log()`, so even this line is a bug:

```javascript
// Bad in a STDIO server
console.log("Server started");
```

Remove every such call. `console.error()` writes to stderr and is a safe replacement. The ban applies to STDIO-based servers; HTTP-based MCP servers can log to standard output.